**Finding where a Claude Tag Bundle is attached in Slack**

To see which Slack workspaces and channels a Claude Tag Bundle is attached to, send the request below. Ownership decides what appears: only the organization's own channels and workspaces show up, because an attachment to anything else has no Bundle Target, the object that represents an attachment. Entries are sorted by `created_at`, with the most recent at the top. Anthropic's beta Claude Tag API names this call List Bundle Targets.

```
GET /v1/organizations/claude_tag/bundles/{bundle_id}/targets
```